**Q: Raw Postgres, no ORM. Which MCP server? And does the answer change on Neon or Turso?**

For direct PostgreSQL access, the claude-automation-recommender skill in the Claude Code Setup plugin recommends PostgreSQL MCP, a Model Context Protocol server that connects Claude to the database. Raw PostgreSQL use with no ORM layer is its first listed trigger. The others are database migrations (schema management), data analysis tasks with complex queries, and debugging data issues by inspecting the actual data.

Those two platforms have their own entries. The skill lists Neon MCP as best for Neon serverless Postgres users, and Turso MCP as best for users of the Turso/libSQL edge database.